To mark exactly which text may go to a customer or supplier, a plant's outgoing documents are wrapped in opening and closing lines, and internal material is kept out of the space between them. A quote opens with `=== CUSTOMER QUOTE — SENDABLE ===`, a supplier request opens with `=== SUPPLIER RFQ PACKAGE — SENDABLE ===`, and each closes with `=== END ===`. Anthropic's Claude for Manufacturing plugin sets this requirement as part of its outbound document check.